The WordPress plugin for Claude lists four tools that fall outside its content tools (names starting with `wpcom-content-`) and its domain tools (names containing "domain"). They appear under Tools on its Claude marketplace page:

```
docs
wpcom-blocks-allowed
wpcom-change-account-currency
wpcom-checkout-url
```

Of these four, `docs` is the only name without the `wpcom-` prefix.